Why would a fenced `svg` block in one assistant turn be renderable inline while a similar block in another turn is not? In the claude-api skill's full eval viewer (`build-report.mjs`), the difference is attachments: a turn that has any loses the automatic "> Render" toggle that fenced `html`, `svg` and `json` blocks in `content` otherwise get. The structured slot is meant to be the single source for an output, so a duplicate screenshot file and reliance on fenced text are both avoided. The place for the output is `Turn.attachments`.